The Claude Academy Skill is something a user can install so that Claude recommends courses or learning paths from Claude Academy. The recommendations are based on how the user works. Claude Academy is Anthropic's collection of courses, tutorials, and use cases for learning to use AI, and Anthropic listed the skill among the ways to use it in a post dated August 20, 2026.